PR Steward, the Claude agent that pushes fixes to GitHub pull requests (public beta, Team and Enterprise plans), has separate controls for a single pull request and for later ones. On one pull request, it stops when you remove the `claude-pr-steward-watching` label or post this comment:

```
@claude stop
```

For pull requests that you open later, the **PR Steward** entry in **Settings > Code** on claude.ai turns it off or limits it. Its address is https://claude.ai/settings/claude-code#pr-steward.